**Summarized range ends on a user message, first kept message is also a user message. Problem?**

Yes, on Claude models with preserved thinking, which check thinking blocks against the conversation behind them. The first kept message (the first one after the compaction block) needs a different role from the last summarized message. It also can't be a mid-conversation `role: "system"` message. In either case the Claude API merges it into the last summarized message, and the condition for keeping thinking valid is broken. One reliable approach is to compact exactly the `messages` of a request you already sent. The kept turns then open with Claude's reply to that request, so the roles differ at the boundary. Compaction with preserved thinking is in beta under the `compact-2026-09-04` header.